**`package.json` in the TypeScript MCP client tutorial**

After `npm init -y`, the `package.json` of the TypeScript Model Context Protocol (MCP) client tutorial needs two updates. It must set `"type": "module"`, and it must define a `build` script. That script runs `tsc`, the TypeScript compiler, and then a short Node.js command that sets mode `755` on `build/index.js` so the file is executable.

```json
{
  "type": "module",
  "scripts": {
    "build": "tsc && node -e \"require('fs').chmodSync('build/index.js', '755')\""
  }
}
```